# Side by side: the `ant` CLI worker and the SDK's `EnvironmentWorker`

Both prebuilt workers serve a `self_hosted` environment in Claude Managed Agents (beta, header `managed-agents-2026-04-01`). `EnvironmentWorker` ships in the Python, TypeScript and Go SDKs.

| Topic | `ant` CLI worker | `EnvironmentWorker` |
| --- | --- | --- |
| Idle limit setting | `--max-idle` | `max_idle` / `maxIdleMs` / `MaxIdle` |
| Default idle limit | `60s` | 60 seconds |
| Turning the limit off | `0` | `None` / `0` / `new(time.Duration)` |
| Executable permissions in skills | Preserved | Preserved |
| Deliverables directory outside the working directory | Not available | Via `allowed_roots` / `allowedRoots` / `AllowedRoots` |

Slash-separated cells read Python, TypeScript, Go.

The idle limit is how long a worker waits on an idle session before letting it go. Neither worker counts idle time with a `requires_action` stop reason. In the SDKs, five minutes is written `300`, `300_000` or `anthropic.Ptr(5 * time.Minute)`.

Skills may include executables that the agent runs directly. Either worker keeps the permissions recorded in the bundle during extraction. Code that fetches skills on its own has to set them.

To gather final deliverables, put a directory's full path in the agent's system prompt and make sure the worker's file tools can write to it. A path inside the working directory, such as `/workspace/outputs` under `/workspace`, works with both.

The two can also cooperate. `ant beta:worker poll --on-work` claims an item, and `handle_item()` (TypeScript `handleItem()`, Go `HandleItem()`) serves it. The method accepts `work_id`, `session_id`, `environment_id` and `work_secret` (TypeScript `workId`, `sessionId`, `environmentId`, `workSecret`; Go `WorkID`, `SessionID`, `EnvironmentID`, `WorkSecret`) and reads the matching `ANTHROPIC_*` variable for each one left out. The poller does not set `ANTHROPIC_WORK_SECRET`, so you supply that value.